**Q: I'm fairly new to Claude Code and saw a Code with Claude session about building a proactive agent workflow. What is "proactive" supposed to mean there? Don't I have to be sitting at my computer for it to do anything?**

Not according to the description of that Code with Claude session, which is about a Claude Code feature called routines. It says that routines "turn Claude Code into a proactive teammate that reads your repo and opens a PR before you've opened your laptop." A repo is a code repository and a PR is a pull request. In the session's framing, then, "proactive" means that Claude Code has already read the developer's repository and opened a pull request before the developer has opened their laptop.